Mei is building a sports trivia app in Python. She told Claude to put a dictionary of athletes and their sports in `<athlete_sports>` tags, then fed her extraction result straight into the JSON parser and got an error, since the result was a list.

The Claude Cookbook recipe "Prompting Claude for JSON mode" (March 3, 2024) handles a single tagged object by selecting the first match with `[0]` and parsing that string:

```python
import json
import re

def extract_between_tags(tag: str, string: str, strip: bool = False) -> list[str]:
    ext_list = re.findall(f"<{tag}>(.+?)</{tag}>", string, re.DOTALL)
    if strip:
        ext_list = [e.strip() for e in ext_list]
    return ext_list

athlete_sports_dict = json.loads(extract_between_tags("athlete_sports", message)[0])
```

The variable `message` holds Claude's reply text. The helper returns a list even when the tag appears once. After this line, Mei has a dictionary with entries such as `'Serena Williams': 'Tennis'`.